Saved conversations in a hiking-route planner already contain a `compaction` block, and the app's HTTP client still adds the `compact-2026-09-04` beta header. When the developer switches on message threads, the Claude Messages API beta that keeps a conversation on the server for a short time, those requests come back as 400s. A request with `thread` is rejected if it sends a `compaction` block with that header. A thread is also append-only, so its earlier turns can't be swapped for a summary. To shrink the conversation, the planner writes the summary in its own code and sends it as an ordinary message in a new create request, with `system`, `tools` and the `message-threads-2026-08-12` header. The relevant fields look like this:

```json
{
  "thread": {"type": "create"},
  "messages": [
    {"role": "user", "content": "Summary so far: three-day loop, two huts booked. Next, plan day two."}
  ]
}
```